**I just turned on Google Calendar in a Claude chat and I'm staring at a blank box. What sort of thing can I type?**

Ask in plain language about your schedule, or request a change. With the Google Calendar connector on, these all work as starting points:

* "What meetings do I have tomorrow?"
* "When is my next meeting with the product team?"
* "Do I have any conflicts next week?"
* "Who's attending the budget review meeting?"
* "Add a 30-minute budget review to my calendar on Friday at 2 PM"

You can keep going in the same conversation with follow-ups about attendees, when an event happens and how long it lasts, or related meetings and patterns. In some settings, such as **Auto**, Claude can make a change like that last one without asking first.